**Q: My customer is keen to start and their EFS status says `pending`. Any harm in letting a little traffic into the EFS workspace while we wait?**

Hold all of it back. A `programs.efs.status` of `pending` means Anthropic hasn't decided on Enterprise Frontier Safeguards (EFS) for that user profile, and the right action is to keep the customer's requests out of the workspace with EFS on and check the status later. Until Anthropic approves the profile for EFS, it can refuse that customer's requests in such a workspace, so your customer's early calls could fail.

The wait is normally short, since Anthropic usually decides within seconds. Retrieve the profile again with `GET /v1/user_profiles/{id}` to see whether the status moved.